**`MEMORY.md` in Claude Code's auto memory directory**

`MEMORY.md` is the index of auto memory, the notes Claude writes for itself in Claude Code. It has one line per memory and loads at session start, up to its first 200 lines or 25KB. Each memory has its own topic file beside it:

```text
~/.claude/projects/<project>/memory/
├── MEMORY.md
├── user_role.md
├── feedback_testing.md
└── ...
```

Claude reads and writes files in this directory throughout a session and relies on `MEMORY.md` to track what is stored where.